The primary thread is the one execution thread that every Managed Agents session on Amazon Bedrock has, in the Claude API's beta interface. Alongside it, a session can have child threads, in any number from zero upward. A thread is represented by a `BetaManagedAgentsBedrockSessionThread` object, which the Get Session Thread (Amazon Bedrock) endpoint returns for a given `session_id` and `thread_id`.